**Q: Slight panic here. The Claude Code Usage Report shows `"amount": 186` for a single model on a single day. Did one developer really spend $186?**

No, that figure is $1.86. In the `model_breakdown` array returned by the Claude API's beta endpoint `GET /v1/organizations/usage_report/claude_code`, `estimated_cost.amount` is expressed in minor currency units, which means cents for USD. The sibling field `estimated_cost.currency` holds the currency code, for example `USD`:

```json
"estimated_cost": {
  "amount": 186,
  "currency": "USD"
}
```

With `USD` as the currency, divide the amount by 100 to get dollars, so 186 becomes $1.86 and 42 becomes $0.42. The number is an estimated cost for using that model, as the field name says, so label it as an estimate in your reports.